`MessageCreateParams`, from the `Anthropic.Models.Messages` namespace of the Anthropic C# SDK, describes a message request to Claude. A basic request fills three properties: `Model`, `MaxTokens` and `Messages`. The user's turn goes into `Messages` as a `UserMessageParam` with its text in `Content`. The finished object is passed to `client.Messages.Create`, and the call is awaited.

```csharp
using Anthropic;
using Anthropic.Models.Messages;

AnthropicClient client = new();

var parameters = new MessageCreateParams
{
    Model = "claude-opus-5-6",
    MaxTokens = 16000,
    Messages = [new UserMessageParam { Content = "What is the capital of France?" }]
};
var response = await client.Messages.Create(parameters);
```